Seven calendar days is the time a team has to answer a Safety Case, Anthropic's request to investigate messages in Enterprise Frontier Safeguards (beta), and the count starts at the file's `created_at`. Missing that deadline without a valid response corresponds to the closing reason `window_ended`. When Anthropic holds your response, the reason is `responded`, and when it stops the case early, `ended_by_anthropic`. These appear in `status.reason.type`, and more values may be added. An open file has no `status.reason`; the field exists once `status.type` is `closed`, where `null` signals that no reason was given.